**Q: Self-hosted Claude Managed Agents: what happens to in-progress agent turns after a DB restore?**

They run again. After you restore a database backup on self-hosted Claude Managed Agents, unfinished turns are executed another time, and as a result the tool calls inside them can be repeated.

Keep this in mind if your agents' tools act on something outside the deployment. For example, if an unfinished turn had already called a tool that creates a ticket, the rerun of that turn can make the same call a second time. Don't assume that each tool call in an unfinished turn happens only once across a restore.